Fast mode is a research preview from Anthropic. According to Anthropic, it generates output much faster, and it is billed at premium pricing. Anthropic's changelog of May 12, 2026, described it this way while announcing that fast mode runs on Claude Opus 4.7 for API accounts, with access by waitlist.